After updating his company's gateway, an IT administrator named Oskar sees new warnings as it starts. They concern settings for Claude Desktop, and he wants to know why they have appeared now and how long he has to act.

The warnings came with Claude Code 2.1.340. That release added gateway startup warnings for four settings that Claude Desktop stops accepting on December 17, 2026. The changelog names one of the four as an example: `chatTabEnabled`.

Oskar's deadline is therefore December 17, 2026, and the startup warnings are his cue to review those settings, `chatTabEnabled` included. The following release, 2.1.341, made a related change: the gateway starts with a warning, instead of not starting, when a `desktop` setting is one that Claude Desktop has removed.